**Claude Mythos 5.2 and Anthropic's verification programs**

Claude Mythos 5.2 offers the capabilities of Claude Fable 5.2 to a restricted group: organizations that Anthropic has verified through one of its verification programs, such as the Cyber Verification Program. When upgrading Messages API code from Claude Mythos 5.1, confirm your organization's access to the new model first, and only then make this edit (Python):

```python
model = "claude-mythos-5-1"  # Before
model = "claude-mythos-5-2"  # After
```